For a quick check before a demo, the founder of a secondhand bookstore app wants to confirm which Anthropic organization her admin key belongs to. She has no SDK installed on the machine and reaches for curl.

Claude Platform's Admin API lives under `https://api.anthropic.com/v1/organizations/*`, and `GET /v1/organizations/me` returns the organization's info. With curl, the credential header is only half of what a request needs. Every request must also carry an `anthropic-version` header, for example `2026-10-21`:

```bash
curl https://api.anthropic.com/v1/organizations/me \
  -H "x-api-key: $ANTHROPIC_API_KEY" \
  -H "anthropic-version: 2026-10-21"
```

The API also accepts the key as `authorization: Bearer`. Whichever header carries the credential, keep `anthropic-version` on each call in a script, including later requests for members, invites or workspaces.